**I want to replace the only bundle on a Claude Tag channel rule. I assume I remove the old one, add the new one, and the self-hosted environment stays put?**

That order loses the environment. A channel rule, which attaches bundles of access to Slack channels by name pattern, needs at least one bundle before it can have an environment. Removing the last bundle also removes the environment, whichever page you remove it from. Deleting the rule removes its environment too.

Reverse the steps: add the new bundle first, for example with **Add bundle** on the rule's page, and then remove the old one. The rule never drops to zero bundles, so it keeps its environment. Changing a rule's bundles or its environment needs an Owner of your Claude organization.